`tres-import-contacts`, the contact import skill in the TRES Finance plugin for Claude Code, reads XLSX files in Python with the `openpyxl` library. The skill notes that openpyxl reads empty rows at the end of a sheet. It therefore skips any row in which all values are `None` or empty.